**Q: Our internal ticketing MCP server isn't deployed yet. Can I upload it to a Claude Platform MCP tunnel and skip standing up infrastructure?**

No, there is nothing to upload a server to. An MCP tunnel on Claude Platform (a research preview feature) routes traffic to MCP servers that run in your private network, and hosting those servers stays with you. At least one running MCP server is a prerequisite for a tunnel deployment. For your case, deploy the ticketing server inside your network first. Then create the tunnel in the Claude Console and run the tunnel stack in that network, so that traffic has a route to the server.